# Comparing Hosting Arrangements in Claude Managed Agents

"Self-hosted" describes two different things in Claude Managed Agents, Anthropic's beta agent harness, and the distinction affects both access and retention.

| Arrangement | What it means |
| --- | --- |
| Cloud sandbox | Sessions run in a sandbox that Anthropic manages |
| Self-hosted sandbox | Sessions run in a sandbox on your infrastructure |
| Self-hosted Claude Managed Agents | The whole service runs on your infrastructure |

**Getting in.** Cloud sandboxes and self-hosted sandboxes are open without applying to the beta. Both require an organization that does not have HIPAA readiness enabled. You also bring credentials for the Claude API or for a cloud platform offering Managed Agents, and you put a beta header on each request to a Managed Agents endpoint.

**Zero Data Retention (ZDR).** Managed Agents sessions run for long periods and resume cleanly after pausing, which they do by storing conversation history, sandbox state, and outputs on the server side. That deliberate statefulness makes the product currently ineligible for ZDR. The single exception is the third row of the table, self-hosted Claude Managed Agents under Legacy ZDR, where storage of that session data is in your hands.

**HIPAA.** Server-side state also puts Managed Agents outside HIPAA Business Associate Agreement (BAA) coverage at present. The self-hosting exception concerns ZDR only, and the HIPAA ineligibility reaches every Managed Agents sub-feature.

**Scope.** The endpoints governed by these data handling rules are `/v1/sessions`, `/v1/environments`, and `/v1/agents`. All three share the same status: not eligible for HIPAA, and not eligible for ZDR outside the Legacy ZDR self-hosted case.